Anthropic's `unit-economics` skill, part of the private-equity plugin in anthropics/financial-services, sets benchmarks for two customer-economics metrics. LTV:CAC, the ratio of lifetime value to customer acquisition cost, is best-in-class above 5x, good above 3x and concerning below 2x. CAC payback, the months needed to recover acquisition cost, is best-in-class under 12 months, good under 18 months and concerning over 24 months.